**Keeping raw tool output out of the context window**

Imagine a server log fetched by a script that prints only the last 10 error lines. Claude's context receives those printed lines, not the full log, and the filtering step spends no model tokens because code performs it. Further fetches in the same run also avoid the overhead of extra model turns. Those three effects explain why invoking 10 tools directly needs roughly 10 times the tokens of a script that invokes them and returns a summary. The Claude API calls this programmatic tool calling; it requires code execution tool version `code_execution_20260120` or newer.